**I save Claude Fable 5.2 conversations from one account and replay them through another one for testing. Does the earlier reasoning come along?**

It comes along only if the second account is linked to the first. The Claude API drops Claude Fable 5.2 thinking blocks that a different account produced. Thinking blocks are the `thinking` entries in a conversation that carry the model's reasoning, so a replay through an unrelated account runs without them.

Send each stored conversation through the account that produced it, or through an account linked to that one. If your archive mixes conversations from several accounts, apply the rule to each conversation individually when you replay against `claude-fable-5-2`.